**Q: I assumed you need real data before you can test a prompt template at all. We don't have any yet, so are we stuck?**

You aren't stuck. The Claude Cookbook notebook "Generate synthetic test data for your prompt template" (August 16, 2024) suggests having Claude make up values for the template's variables, the `{{double-brace}}` placeholders that get filled in later. The notebook names two situations where this helps. One is yours: no real-life values are available to substitute in. The other is having real values but not being allowed to test on them for privacy reasons. In both cases the notebook uses the Claude API to generate stand-in values so that the template can still be tested.